The Claude apps gateway, a self-hosted service that runs in a Google Cloud project between Claude Code and Claude on Google Cloud, centralizes telemetry setup. An administrator sets a telemetry destination on the gateway, and the gateway then turns telemetry on for signed-in developers, so no machine needs its own configuration. Each export is tagged with the developer's verified email and identity provider (IdP) groups taken from their sign-in, instead of values configured on the client side.